**Q: I'm developing a mod and loading it into Claude Code with `--plugin-dir`. I'm in `acceptEdits`, but when Claude edits files in that folder, it asks me. Why is my own dev folder special?**

Claude Code treats a directory loaded with `--plugin-dir` as a protected path, because it reloads and runs a mod's code from that directory when a file changes. Protected-path writes follow a rule per permission mode: `acceptEdits` and `default` prompt, `auto` sends the write to the classifier, `dontAsk` denies it, and `bypassPermissions` allows it.

The folder where Claude saves the mods it writes for you is protected as well. That's `~/.claude/dev-mods/`, or `dev-mods/` in the directory that `CLAUDE_CONFIG_DIR` points to.